**`external_storage.recovered` is not a step to wait on**

`external_storage.recovered`, sent by Claude API organization webhooks (beta) when a customer-owned storage bucket passes a check after `external_storage.failed`, might not arrive, so a recovery procedure shouldn't pause for it. The bucket's `status.healthy` field in the Admin API also lags behind a fix: it usually remains `false` until the next check passes. When writes to the bucket still work, look for a changed setting. An added lifecycle rule is one example, and it fails the check too.